A team that wants Claude to produce diagrams, flowcharts, process maps or whiteboards, and wants to edit the results afterward in Lucidchart and Lucidspark, can use the Lucid plugin. According to its entry in the Claude marketplace, the plugin creates those four kinds of visuals in a form that the team can edit. It can be added to Claude from the page claude.com/marketplace/plugins/lucid.